**My understanding is that the Zoom Video SDK on Windows can give me one participant's raw audio on its own, not just everyone blended together. Correct?**

Correct. The Windows `IZoomVideoSDKDelegate`, as listed in the Zoom plugin's delegate reference, has three raw audio callbacks, and each delivers an `AudioRawData*`. `onOneWayAudioRawDataReceived` carries audio from a specific user and also passes the `IZoomVideoSDKUser*` it belongs to. `onMixedAudioRawDataReceived` carries the mixed audio from all participants. `onSharedAudioRawDataReceived` carries shared audio.

```cpp
void onMixedAudioRawDataReceived(AudioRawData* data) override {}
void onOneWayAudioRawDataReceived(AudioRawData* data,
                                  IZoomVideoSDKUser* user) override {}
void onSharedAudioRawDataReceived(AudioRawData* data) override {}
```